**Q: Does Anthropic have anything ready-made for writing performance reviews?**

A: Yes. The human-resources plugin in Anthropic's GitHub repository anthropics/knowledge-work-plugins includes a skill called `performance-review`, defined in the file human-resources/skills/performance-review/SKILL.md. It generates performance review templates and helps structure feedback, and it covers three kinds of work: self-assessments, manager reviews and calibration prep. You invoke it with the slash command `/performance-review`, and its argument is an employee name or a review cycle. The file's usage line and argument hint look like this:

```
/performance-review $ARGUMENTS
argument-hint: "<employee name or review cycle>"
```

The plugin is designed primarily for Cowork, Anthropic's agentic desktop application, though it also works in Claude Code.